**A note to the new platform engineer, about federation rules**

You will inherit our `anthropic_federation_rule` resources, managed with the Anthropic Terraform provider, so here is how a rule's workspaces get decided.

Three things control where a rule is enabled. The rule's own `workspace_id` enables it in a single workspace. Each separate `anthropic_federation_rule_workspace` resource adds one more. The `applies_to_all_workspaces` flag overrides both: while it is `true`, the rule is enabled everywhere, no matter what the `workspace_ids` list contains. In that state, creating or destroying an `anthropic_federation_rule_workspace` edits the list and nothing else, so destroying one takes no workspace away from the rule.

When you need a rule confined, change two arguments together in one apply:

```hcl
resource "anthropic_federation_rule" "ci" {
  # ...
  applies_to_all_workspaces = false
  workspace_id              = "wrkspc_00000000000000000000000"
}
```

Check `workspace_ids` afterward. The rule is now enabled in exactly the workspaces on that list, and the list can hold more than the one you just set.

One more habit to learn concerns colleagues who work outside Terraform. If somebody disables the rule in a workspace that one of our `anthropic_federation_rule_workspace` resources names, the next `terraform plan` shows it, and the next `terraform apply` enables the rule there again. For a rule that still has `applies_to_all_workspaces` set to `true`, that outside change only touches the list. Before you apply over it, look in the Compliance API, which records the change and who made it. To remove the workspace on purpose, remove the resource that names it.